Security assessment for federal cloud services follows a standardized approach, and the program that provides it is the Federal Risk and Authorization Management Program, usually shortened to FedRAMP. Its name appears in the FedRAMP High authorization that Anthropic announced on April 2, 2025 for Claude models running through Vertex AI, Google Cloud's platform.